**Which of Claude's file operations does Security Guidance watch, and does it check before or after the file changes?**

The Security Guidance plugin from the Claude marketplace watches three operations: Write, Edit, and MultiEdit. It includes a security reminder hook that intercepts those operations and scans the code for dangerous patterns before the changes are applied. The check therefore happens ahead of the modification to the file. If Claude tries to use Write, Edit, or MultiEdit with code that contains a potentially unsafe pattern, such as `eval()` or `innerHTML`, the user sees a warning before the edit proceeds.